**Why a Zoom local recording did or didn't start**

Working out why a Zoom Meeting SDK local recording failed to begin on Windows comes down to a return code. In the Zoom plugin's local-recording guide, kept in Anthropic's knowledge-work-plugins repository, missing permission shows up as `SDKERR_NO_PERMISSION`. Being unable to record at the moment, possibly because the meeting hasn't started, is `SDKERR_WRONG_USAGE`. A failed recording service is `SDKERR_SERVICE_FAILED`, `SDKERR_NO_RECORDING_IN_PROGRESS` means no recording is in progress, and `SDKERR_SUCCESS` means recording started. The guide's example handles each as a `switch` case on the `SDKError` from this call:

```cpp
SDKError err = g_recordController->StartRecording(startTime);
```